A grant application for a nonprofit's homework-help line needs a monthly figure for quicker Claude replies, assuming 10 million input tokens and 2 million output tokens. Fast mode (`speed: "fast"`) has three price levels, in USD per million tokens (MTok):

| Models | Input | Output | This workload |
| --- | --- | --- | --- |
| Claude Opus 5.6, Claude Opus 5.5 | $8 | $40 | $160 |
| Claude Opus 5 | $10 | $50 | $200 |
| Claude Fable 5.2, Claude Mythos 5.2 | $16 | $80 | $320 |

These totals are a base. Prompt caching multipliers and the data residency multiplier apply on top of fast mode prices. On Claude Models on Google Cloud (Google managed), Google Cloud sets its own fast mode prices.

Availability narrows the choice as well: fast mode is in research preview for Claude Opus 5, and Claude Opus 5.6 has it only on the two Claude Models on Google Cloud platforms.